# Worked example: automating Zoom recording downloads with the Zoom plugin's REST API skill

A developer wants a server to download Zoom cloud recordings automatically and opens `build-zoom-rest-api-app`, the REST API reference skill in the partner-built Zoom plugin in anthropics/knowledge-work-plugins.

**Picking an API.** The skill is built on two Zoom interfaces: REST API v2, which it marks as current, and GraphQL v3, which it marks as beta. The developer chooses REST v2.

**Getting a token.** Implementing an OAuth flow and managing tokens is the job that the skill assigns to a related skill, `zoom-oauth`, so the developer turns there for that part.

**Reading long result sets.** A call returns more results than fit on one page. The skill's Quick Reference says to paginate with `next_page_token`, so the developer uses it and skips `page_number`, which the skill describes as legacy.

**Fixing a failed download.** The first recording does not download. For this symptom the skill gives two instructions, authenticate with a Bearer token and follow redirects, and it links to the Recording Pipeline example at `examples/recording-pipeline.md`. The developer checks the client against both.

**Extending the project.** Three other related skills cover later needs. `zoom-webhooks` offers deep webhook implementation and the event catalog, which suits a pipeline whose downloads are triggered by webhooks. `zoom-websockets` handles WebSocket event streaming. For cross-product patterns and community repos, the skill names `zoom-general`.